**`/batch` and WorktreeCreate hooks**

`/batch` is a Claude Code command whose range of use grew in version 2.1.281. Before that release it ran only inside a git repository. It can now also run where a WorktreeCreate hook provides the agent worktrees, and running it inside a git repository remains supported.